A backend developer at a logistics firm has two requests on her desk. The warehouse leads want short shipment updates posted in Zoom Team Chat under their own names, and the dispatchers want a bot that answers slash commands. She assumes this means building two separate applications.

One application can do both jobs. The API Selection Guide in the team-chat skill of the partner-built Zoom plugin (in Anthropic's knowledge-work-plugins repository) says a single app can use both the Team Chat API and the Chatbot API. It lists "I can only use one API per app" as a misconception.

Each API keeps its own authentication and endpoint. Updates sent as a person use User OAuth and `POST https://api.zoom.us/v2/chat/users/me/messages`. Bot messages use Client Credentials and `POST https://api.zoom.us/v2/im/chat/messages`. The guide warns that most implementation issues come from mixing user-type auth with bot-type endpoints, or the opposite.